Two PHP workers at a seed supplier share an AWS account. The catalogue-blurb worker calls Claude Opus 5.5, while the label-checking worker still depends on a model from before Claude 4.7. Someone proposes tidying up by giving both the newest library release.

On Amazon Bedrock, that would put the second worker on an API version that its model can't use. Releases 1.0.0 and later of `anthropic-ai/sdk`, Anthropic's PHP SDK, send API version `2026-10-21`. Bedrock accepts that version only for Claude 4.7 and later.

The catalogue worker, on `anthropic.claude-opus-5-5`, can use 1.0.0 or later. The label checker has to stay on the 0.x line for as long as it uses a model older than Claude 4.7:

```bash
composer require "anthropic-ai/sdk:^0.61"
```

The two workers therefore keep different version constraints until the older model is replaced.